**I'm new to HR and worried about getting an outdated overtime rule. My understanding is that the claude-for-legal wage-hour-qa skill makes Claude look the rule up instead of just recalling it. Correct?**

Yes, that is the instruction. The wage-hour-qa skill in Anthropic's claude-for-legal repository tells Claude not to state a wage-and-hour or employment rule from memory. Every answer is meant to rest on a researched, cited primary source, such as a statute, regulation, wage order or case, that has been verified for currency, meaning checked to be the law now in effect. The skill's reason is that thresholds, exemption criteria and final-pay timing change frequently and vary by state. When Claude cannot verify the current law, it is told to say so and flag the point for attorney verification. Citations should still be checked before anyone relies on them.